**Authenticating a Managed Agents request**

To be accepted, a request to the Claude Managed Agents API (beta) has to carry an API key and state an API version. A developer writing raw HTTP calls can put the key in either of two places. One is a Bearer token in the `Authorization` header, which is what SDK releases sending version `2026-10-21` do. The other is the `x-api-key` header. The version travels in its own mandatory header, named `anthropic-version`.

```
Authorization: Bearer <key>
anthropic-version: 2026-10-21
anthropic-beta: managed-agents-2026-04-01
```